**Telling what a Managed Agents session is doing**

Four situations are distinguished for a session in Claude Managed Agents, which is in beta, and each has its own status value. While the agent carries out work, the session reports `running`. When the agent needs input before it continues, the session reports `idle`. After a transient error, the session retries with no action from the developer and reports `rescheduling`. Once the session has ended, the status is `terminated`.